**Planning a new MCP server that will sit behind a Claude Platform MCP tunnel. Any constraint on which IP version it listens on?**

Yes: give it an IPv4 address the proxy can reach. In MCP tunnels on Claude Platform, which are in research preview, the connection from the proxy to the upstream MCP server supports IPv4 only. By default that address must also lie in the RFC1918 private ranges, unless you change `upstream.allowed_ips`.

When you read the tunnel's network requirements, you will see an egress range for cloudflared, the component that connects outbound to the tunnel edge. That range describes the cloudflared-to-edge hop, which is separate from the proxy-to-upstream hop and does not change its IPv4-only rule.